**Pull request description: fix event ordering in the Claude Managed Agents client (Python)**

**Context.** Our client uses the session event stream of Claude Managed Agents. The feature is in beta under the header `managed-agents-2026-04-01` on the Claude API, Amazon Bedrock, Claude Platform on AWS, and Claude Models on Google Cloud (Anthropic managed).

**Change 1: stream before send.** The start path called `client.beta.sessions.events.send(session.id, events=[...])` and opened the stream afterward. Streams carry only events emitted after they open, so that order was a race that could drop the first events. The send now happens inside `with client.beta.sessions.events.stream(session.id) as stream:`.

**Change 2: stream before list.** The reconnect path now uses the third events method, `list`, which returns the session's history and also takes the session ID first:

```python
with client.beta.sessions.events.stream(session.id) as stream:
    history = client.beta.sessions.events.list(session.id)
    seen_event_ids = {past_event.id for past_event in history}

    for event in stream:
        if event.type == "event_start" or event.type == "event_delta":
            continue
        if event.id in seen_event_ids:
            continue
        seen_event_ids.add(event.id)
        if event.type == "session.status_idle":
            break
```

History is fetched while the stream is open and buffering. Live events whose IDs came back in the history are dropped, and fresh IDs are added to the set. We skip `event_start` and `event_delta` because this connection doesn't enable delta previews, the feature that shows text during generation.

**Change 3: separate constants for webhooks.** One constant served both the stream loop and the webhook handler. Stream types follow `{domain}.{action}`, but webhook event types are their own set and some names differ. The stream keeps `session.status_idle`, and the webhook handler now matches `session.status_idled`.